# Worked example: adaptive thinking on Claude Opus 5.6 with cURL

A developer wants Claude Opus 5.6 to solve an arithmetic problem at high effort, calling the Claude Messages API from a shell with no SDK. The request uses adaptive thinking, the form of extended thinking that takes no token budget.

```bash
curl https://api.anthropic.com/v1/messages \
  -H "Content-Type: application/json" \
  -H "x-api-key: $ANTHROPIC_API_KEY" \
  -H "anthropic-version: 2026-10-21" \
  -d '{
    "model": "claude-opus-5-6",
    "max_tokens": 16000,
    "thinking": {
      "type": "adaptive",
      "display": "summarized"
    },
    "output_config": {
      "effort": "high"
    },
    "messages": [{"role": "user", "content": "What is 27 * 453?"}]
  }'
```

Three headers accompany the call: `Content-Type: application/json`, `x-api-key` for authentication, and `anthropic-version: 2026-10-21`.

Two objects in the body relate to thinking, and each setting has its own place. `display` sits inside `thinking`, next to `type`. `effort` sits inside `output_config`, a separate top-level object.

The `effort` value matters here because it sets the depth of thinking on Claude Opus 5.6. Without it, the request would run at `medium`, the default on Claude Opus 5.6, Claude Sonnet 5.6 and Claude Opus 5.5. The developer wants `high`, so the value is stated. Claude Opus 5 differs, with a default of `high`.

`"type": "adaptive"` is the recommended setting well beyond this one model. It is the choice for Opus from version 4.6 on, Sonnet from version 4.6 on, and Fable and Mythos 5, 5.1 and 5.2.

To print the answer, capture the JSON in a variable named `response` and select the text blocks:

```bash
echo "$response" | jq -r '.content[] | select(.type == "text") | .text'
```